**Commit, push, resume: the pre-update check**

Three session actions make up the check before an operator rolls a new Claude Code version across self-hosted runners: committing, pushing, and resuming. Run them on one updated runner placed in a test environment, while the rest of the fleet stays on its current version. Apply the setup-specific changes before touching the other runners. This procedure is for updates to Claude Code v2.1.345 or later in self-hosted environments, which Team and Enterprise plans can use in public beta.